A trace that stops at the Anthropic SDK's tool span, with nothing from the MCP server below it, may reflect the MCP library in use. TypeScript, Go, Java, Ruby, and PHP MCP SDKs pass no trace context to the server on their own. The C# `ModelContextProtocol` package passes it, as does Python's `mcp` package at version 2.0 or later. Even then, the server's spans join your OpenTelemetry trace only if the server reads the context where those libraries put it, in `_meta`.